**My server restarted halfway through an mcpdo load test and the connection dropped. Do I get any results, and do I need to reconnect by hand?**

You do get results. A lost connection ends an `mcpdo tools/call --load` run early, and the summary covers whatever completed, flagged like this:

```json
"stoppedEarly": { "reason": "connection_lost" }
```

Calls that were still in flight at the drop are counted as `errors` and listed under `errorMessages` as `AbortError: load run stopped: <detail>`. There's no manual reconnect: your next command revives the connection as usual.

A different case is a server that stays connected but keeps failing calls. That stops the run with `consecutive_errors` instead, matching the MCP Inspector CLI's behavior.